`-o jsonpath='{.data.ca\.crt}'` is the part of the Helm fingerprint command for a Claude Enterprise MCP tunnel that selects the certificate authority (CA) certificate from the secret. The dot inside `ca.crt` carries a backslash escape. The selected value then passes through `base64 -d`, and only the decoded result reaches `openssl x509`.

```bash
kubectl -n mcp-tunnel get secret mcp-tunnel -o jsonpath='{.data.ca\.crt}' | base64 -d |
  openssl x509 -noout -fingerprint -sha256 | cut -d= -f2 | tr -d : | tr A-F a-f
```

It applies on release 3.0.0 or later, to installs without your own server certificate.